**Q:** Why would Sourcegraph bother with three Claude 3 models in Cody instead of one?

**A:** Because they were suited to different jobs. According to Anthropic's case study on Sourcegraph, each Claude 3 model (Haiku, Sonnet and Opus) was optimized for a different level of speed and intelligence, and each excelled at different functions within Cody, Sourcegraph's AI coding assistant. The case study also gave a cost reason: the models helped Sourcegraph keep its costs low without compromising quality. As examples of the split, Claude 3 Sonnet was the default on the free plan, while Claude 3 Haiku was an option where rapid responses were critical.